Rohan owns a furniture store and hesitates before linking his payments account to an AI assistant. His worry is practical: could a badly worded question from a staff member send money somewhere or refund the wrong customer?

The marketplace listing for Pine Labs Payments Assistant addresses this directly. It says that the payments, settlement, subscription and reporting tools are read-only: they retrieve and explain the merchant's data. It also states: "No tool in this connector can move funds, issue refunds, or modify your account." According to the listing, then, Rohan's staff can ask Claude to pull orders and refunds over a date range or check a settlement's status, but they cannot issue a refund through the plugin. Any refund or account change has to be made outside it.